A mobile app tester wants Claude to work with screenshots from a small phone display. The images fall short of the size usually advised for desktop agents, and he asks how to prepare them.

The README of the Anthropic Computer Use Demo, part of the anthropics/claude-quickstarts repository, recommends XGA resolution (1024x768) for anyone implementing computer use, the beta feature that lets Claude control a computer. For lower resolutions or smaller devices, with mobile devices as its example, the advice is to add black padding around the display area until it reaches 1024x768.

He therefore surrounds each phone screenshot with black until the whole image measures 1024x768. The README handles the opposite case differently: images from higher resolutions are scaled down to XGA, and the coordinates are mapped back to the original resolution proportionally.